# Worked example: converting a visually located field to PDF coordinates

FORMS.md, the form-filling guide of the pdf skill in Anthropic's anthropics/skills repository, describes a Hybrid Approach for PDFs without fillable fields. Some fields are located by structure extraction, which yields PDF coordinates, and the rest are located by eye on page images, which yields pixels. The guide requires that fields.json, the file listing each field's bounding boxes, end up in one coordinate system, namely PDF coordinates declared with `pdf_width` and `pdf_height`.

Suppose a page measures 612 by 792 in PDF coordinates and its image is 1700 by 2200 pixels. An entry area was measured on the image as `[255, 175, 720, 218]`. The guide's conversion formulas are pdf_x = image_x * (pdf_width / image_width) and pdf_y = image_y * (pdf_height / image_height).

Both ratios come to 0.36 here, since 612 / 1700 = 0.36 and 792 / 2200 = 0.36. The four values convert as follows:

- 255 * 0.36 = 91.8
- 175 * 0.36 = 63
- 720 * 0.36 = 259.2
- 218 * 0.36 = 78.48

The label box, measured at `[120, 175, 242, 198]`, converts the same way. The entry then sits beside the structure-extracted fields under a PDF page declaration:

```json
{
  "pages": [
    {"page_number": 1, "pdf_width": 612, "pdf_height": 792}
  ],
  "form_fields": [
    {
      "page_number": 1,
      "description": "Last name entry field",
      "field_label": "Last Name",
      "label_bounding_box": [43.2, 63, 87.12, 71.28],
      "entry_bounding_box": [91.8, 63, 259.2, 78.48],
      "entry_text": {"text": "Smith", "font_size": 10}
    }
  ]
}
```

Filling does not start yet. Claude is instructed always to validate first with `python scripts/check_bounding_boxes.py fields.json` and to fix any errors it reports in fields.json before going on.